**Turning off Web Fetch when your MCP server does the fetching**

Shutting down page fetching in Claude Desktop on third-party (3P) takes two steps if your own MCP server performs the fetches. First, put `"WebFetch"` in `disabledBuiltinTools`. Second, deal with the server: delete its `managedMcpServers` entry, or mark your fetch tool `"blocked"` under `toolPolicy`. A tempting shortcut falls short, because dropping just the routing key leaves your tool available to Claude as an ordinary MCP tool. That routing key is `replacesBuiltinTools`, as in `"replacesBuiltinTools": { "WebFetch": "fetch_page" }`.